# Drafting answers to a hospital's vendor questionnaire about Claude API use

A software vendor processes protected health information (PHI) through the Claude API under HIPAA readiness, which rests on a Business Associate Agreement (BAA) signed with Anthropic. These model answers describe the arrangement's limits accurately.

**Q1. Does the agreement cover every Anthropic product your staff might use?**
No. Claude Code is outside HIPAA readiness, and so are the consumer plans: Claude Free, Pro, Max, and Ultra.

**Q2. Are beta API features covered?**
Generally not. A beta feature falls under the BAA only when Anthropic's feature eligibility table, published with its API data retention documentation, explicitly lists it as eligible.

**Q3. Anthropic also offers Enterprise Frontier Safeguards (EFS). Does that apply to our patients' data?**
EFS is a separate data handling arrangement, and EFS ZDR (zero data retention) is in beta. It is not a HIPAA-eligible service and the BAA does not cover it, so PHI must never be sent to a workspace that uses EFS.

**Q4. Which account data does the BAA assume is free of PHI?**
Four kinds of field are not expected to contain it: workspace names, billing data, support tickets, and user information, meaning name, email and phone number.

**Q5. Is any other data left outside the arrangement?**
Yes. Flagged content and legal holds are not covered by HIPAA readiness; Anthropic describes them under retention that applies regardless of arrangement.

Before the answers go out, the vendor should compare them with its signed BAA, which is the official record of the features that are covered.